**Looking up the identifiers for a federated tunnel deployment**

A deployment in which the tunnel stack authenticates through Workload Identity Federation must be told which rule and which organization to use. This is programmatic access for MCP tunnels, in research preview on Claude Platform. Because rules belong to the organization and the tunnel doesn't store them, the lookup happens at `platform.claude.com/keys/workload-identity?tab=rules`, where the `fdrl_...` value is the federation rule ID. The UUID on the Claude Console's **Organization** settings page is the second item, the organization ID.